Deciding where activity and content copies live over the long term, working out how exported data lines up with events in a SIEM (security information and event management) system, and picking a method for reading the Activity Feed are questions that a list of endpoints does not settle. Together they form the three design decisions behind any production integration with the Compliance API on Claude Platform, and they stand apart from the individual endpoints being called.